Every quarter, Tomás, a VP of engineering at a mid-sized software firm, spends weeks fitting projects onto a calendar, and then watches the calendar slip. He wonders whether the habit of planning around deadlines still makes sense now that his engineers work with AI tools.

Will Larson, CTO at Imprint, takes up that question in his on-demand webinar "How to Roadmap with Decisions Rather Than Dates" on claude.com. Its description argues that many of the "best practices" of engineering leadership were built around managing dates, timelines and priorities. It then says that, as AI harnesses have improved over the past two years, it is increasingly possible to run a roadmap constrained by decisions rather than dates. The session discusses how to move towards operating in a decision-constrained engineering organization. It belongs to the Guest Lecture: Leadership in Engineering series, where views are the speakers' own, not Anthropic's.